A team behind a code-migration service runs three tiers of agent, built on Haiku, Sonnet and Opus, and plans to send all of them the same mid-task reminder to ask a stronger model for guidance. The agents use the advisor tool (beta on the Claude Messages API, header `advisor-tool-2026-03-01`), in which the working model, called the executor, can consult an advisor model.

The reminder, known as the mid-conversation nudge, should be applied per executor, because its effect in Anthropic's testing differed:

- Claude Haiku 4.5 executors gained roughly 7 percentage points in task pass rate.
- Sonnet executors showed no measurable change.
- Opus executors had slightly lower pass rates.

The team should leave the nudge off the Opus tier. On the Sonnet tier, they should first measure the turn at which the executor normally makes its first advisor call and, if it already calls reliably, place any nudge after that turn.